**Do I need to report the stuff I eliminated early in a latency search, or only the winning setups?**

Report it. A measured latency search on a Claude API workload, which weighs many changes on an eval, adds a section named "combinations by configurations" to the standard latency-optimization report. A configuration is one mix of model, effort and thinking. A combination is a set of other changes switched on together, tried on the best configurations.

The section includes three things about eliminations: what the first pass dropped, the number on which each drop was made, and what was left out. A pass is a run of several configurations over the same tasks, interleaved with the baseline. Naming a dropped item without its number leaves the section incomplete.